**I assumed the tool runner had one spelling everywhere, but `tool_runner` doesn't exist in my Java Claude client. What gives?**

The name follows each language's conventions, so the Python spelling won't carry over. The tool runner, the SDK feature that runs Claude's tool-calling loop for you, is reached through the beta messages client in each of these SDKs:

| Language | Call |
|---|---|
| Java | `client.beta().messages().toolRunner()` |
| Python | `client.beta.messages.tool_runner()` |
| TypeScript | `client.beta.messages.toolRunner()` |
| PHP | `$client->beta->messages->toolRunner()` |
| C# | `client.Beta.Messages.ToolRunner()` |
| Go | `client.Beta.Messages.NewToolRunner()` |

For Java, note that `beta()` and `messages()` are method calls with parentheses. Go is the one whose name carries a `New` prefix, and C# capitalizes all three parts after `client`.